**Shared balance and the Analytics page**

A billing account's balance in Claude for government is shared by every organization that the account funds. The figure on the Billing page therefore describes the whole account and is not a separate allotment for one organization. The Analytics page is where an individual organization's own usage is shown. A billing account is the funding pool that pays for one or more organizations in a tenant.